Auditing traffic, Samir finds that a session behind his self-hosted Agent Proxy fetched a page from `code.claude.com`, although none of his Claude Tag bundles, which decide the hosts that sessions reach, allows it.

This is default behavior. Depending on the organization and the kind of session, some Anthropic hosts are reachable without any bundle allowing them. The default includes:

* `*.frame.claudeusercontent.com`, the Artifact host
* `code.claude.com`, the Claude Code documentation
* `claude.com/docs`, `claude.com/blog`, and `claude.com/resources/articles`, for `GET` and `HEAD` requests over HTTPS

The proxy attaches no credential when it forwards requests to these hosts. Samir should note that the Artifact host also serves pages published by people outside his organization. He can block any of these hosts with a blocked domain in a bundle or with a request hook.